Rule 4 of a measured latency search defines what counts as a difference in seconds. The search weighs many speed changes to a Claude workload on an eval, and this rule names the test chosen for comparing two versions. For the quick first pass over the model configurations (combinations of model, effort and thinking), it fixes two more things: the subset of tasks, and the margin under the quality bar that drops a configuration. An example margin is the quality noise plus a few points.